**Decision guide: where can this batch job run on Claude Platform?**

Anthropic Human Review lets a small Anthropic team examine what automated safety monitoring finds. Whether the Batch API works in a workspace depends on that setting and on whether the organization has a Legacy Zero Data Retention (ZDR) arrangement.

**1. Is Anthropic Human Review on in the sending workspace?**
If so, the restriction described here doesn't apply. Send the batch.

**2. Review is off. Does the organization have a Legacy ZDR arrangement?**

- *No.* The Batch API is available.
- *Yes.* The Batch API can't be used from this workspace. Send the requests through the Messages API, or submit the batch from a workspace where review is on.

**3. Has the workspace moved to Enterprise Frontier Safeguards (EFS)?**
EFS, which provides customer-owned storage and customer-run review, changes neither answer in step 2. The test is the organization's arrangement, so a Legacy ZDR organization remains restricted in workspaces that have moved to EFS.

**4. Who stores the batch?**
Anthropic does, with review on or off. That holds in EFS workspaces too, and there the organization's own reviewers can't review batch requests.

**A distinction to keep straight.** Legacy ZDR appears in two rules with different scopes. The batch rule above applies at the level of the organization. The monitoring rule applies per workspace: automated misuse checks on prompts and responses run wherever a workspace has Anthropic-managed storage or EFS, and they don't run on workspaces on Legacy ZDR. Those checks are fully automated, show content to no person, and create no `anthropic_access` event, the record of a person at Anthropic viewing data.